**Q: No `cost` in the JSON going to my Claude Desktop status line program. OK to just print $0?**

Don't show $0, because an absent `cost` doesn't mean the session was free. Claude Desktop on third-party (3P) leaves a field with no value out of the JSON that it sends to the status line program, which is the program that prints your text above the message box. Check each of these causes:

* The `inferenceModelPricingEnabled` key is off.
* The session has no priced estimate yet. This happens before Claude Desktop records the cost of the session's first turn, and when the session has used only models with no price.
* Claude Desktop couldn't read its usage ledger, the local record of these cost estimates.

One option is to print nothing while `cost` is missing, so that no line shows.